Instant Website by WeInc lets a user change their site by asking Claude. Typical requests are new hours, a new service or a different headline. Claude edits the words in the chat, and it publishes the change when the user says so. The plugin's tools for changing the words are `read_website` and `edit_website`, and "Change my website" is one of its starter prompts.